To get one consolidated quality report for a Qase project, a user of the Quality Supervisor plugin can start a full sweep of that project. The plugin, listed in the Claude marketplace and driven through the Qase MCP server, provides a single command for this purpose. That command is the following:

```
/quality-report
```